Asking questions of an incident.io workspace from Claude is covered by three tools named `ask_telemetry`, `ask_incident` and plain `ask`. They come with the incident.io connector, whose Claude marketplace entry also names `feedback` and `analysis_start` among its tools. That entry presents the connector as a way to see and manage everything in incident.io.